A live sports commentary app sets `speed: "fast"` on every request, because viewers notice any lag between a goal and the caption. The setting lives in a shared helper that nobody has looked at since the app launched on Claude Opus 5.5. The team now plans to swap the model to Claude Opus 5.6.

That setting asks for fast mode, and it can break the switch. If fast mode isn't available for a given Claude Opus 5.6 request, setting `speed: "fast"` returns an error, so the caption would not be generated at all.

The team should check the availability of fast mode for its Claude Opus 5.6 requests before changing the model ID to `claude-opus-5-6`. It should then update the requests that ask for fast mode, which in this app means revisiting the shared helper so that it doesn't attach the setting where fast mode isn't offered.